**Decision guide: choosing the next step after each Resumable Messages response**

Resumable Messages is a Claude API beta (header `resumption-2026-10-08`) that lets one assistant turn stretch over a series of requests. When a response pauses, it hands back a resumption token, and a later request uses it to carry on. Every response has `stop_details` while the feature is enabled, so the decision starts there.

This Python function works on a parsed JSON response body:

```python
def next_step(body: dict) -> str:
    resumption = body["stop_details"].get("resumption") or {}
    if resumption.get("type") == "available":
        return "resume"
    reason = body["stop_reason"]
    if reason == "refusal":
        return "fallback"
    if reason == "tool_use":
        return "client tools"
    if reason == "schema_enforcement_failed":
        return "discard"
    if reason in ("max_tokens", "server_timeout", "pause_turn",
                  "model_context_window_exceeded"):
        return "no token"
    return "turn ended"
```

| Result | What to do |
| --- | --- |
| `resume` | Send a later request that resumes the turn with the token. |
| `fallback` | Don't run the tool calls. The `resumption` type can be `available_on_other_model`, and a different model can take over the refused turn. |
| `client tools` | Add this response's `content` to the turn's `assistant` message, and follow the client tool rules, since earlier responses can hold tool calls too. |
| `discard` | In this rare case, drop the response and run none of its tool calls. |
| `no token` | Use the documented way of continuing a tokenless turn. |
| `turn ended` | A value such as `end_turn` closes the turn. |

The function tests for `available` specifically because new types can be added. A missing token doesn't always mean a finished answer: the output may have been cut short and still be continuable.

Tools aren't the only feature with its own rules here. The SDK, message threads, and the Message Batches API have them as well.